A recruiter named Tobias is walking between interviews when his phone shows a drafted reply to a candidate, waiting for his go-ahead. He's tempted to tap yes without opening it.

The draft comes from Claude Duet (research preview), a proactive agent that works in the apps you connect. When it checks with you before an important action, such as sending an email or making a purchase, it shows what it's about to do and waits for approval. Tobias should read that request first, because Claude Duet can make mistakes. It may misunderstand an email thread or misjudge how urgent something is.

If he has no time to read now, he can leave the request. Claude Duet finishes the rest of the task and brings the approval back later. Once he's seated, he reviews the draft against the thread and only then confirms it.